**With no workspaces, what ties the token down?**

Amazon Bedrock users, like users of Claude Models on Google Cloud (Google managed), have no workspaces for a fallback credit token to belong to. There the token, which a refusal supplies for a retry on another model in the fallback credit beta (`fallback-credit-2026-07-01`), is bound to the identity of the caller. In practice both calls, refused request and retry, need identical credentials. A retry that fails this check gets the wrong-organization 400 `invalid_request_error`, and on these two platforms the message closes with `this account`.